A company already calls the Messages API for its document-summarizing product and is now adding an agent server on its own hardware. The developer filling in the architecture overview wants to know whether the agent's model traffic falls under different retention rules from the existing calls.

In self-hosted Claude Managed Agents, the inference provider is the service that answers the server's model calls, and the default is the Claude API. With that provider, the data retention agreement and settings that your organization has with Anthropic apply to what the server sends to the model and what comes back.

If the organization has a legacy zero data retention (Legacy ZDR) arrangement, it covers these Claude API calls in the same way as other Messages API calls. Anthropic's commercial data retention policy describes standard retention. Some models carry their own data retention requirement, which applies wherever they're offered.